**Q: I installed Claude for Windows from the Microsoft Store. Since the faster-update channel supports Windows, I assume I can use it too?**

No, a Microsoft Store install is one of the two exceptions. Latest, the Claude Desktop release channel that gets fixes sooner than the default Stable channel, is available in both Claude for Mac and Claude for Windows, according to Anthropic's changelog entry of November 17, 2026. It is not available on Microsoft Store installs, and it is also not available on computers where IT has set a Claude policy. Windows support alone is not enough, then: your copy has to fall outside both of those cases before you can switch to Latest.